**The round-trip cost of tool search (Claude Agent SDK)**

Tool search, which defers tool definitions until the agent looks them up, adds one extra round-trip each time Claude searches for tools. For large tool sets, the smaller context carried on every turn offsets that cost. The balance changes for small sets. With fewer than about 10 tools whose definitions fit comfortably in the context window, loading everything upfront is typically the faster choice.